**Troubleshooting: a Managed Agents session spent more than its budget**

*Applies to:* session budgets in Claude Managed Agents (beta, header `managed-agents-2026-04-01`).

*Symptom:* You set `max_list_cost` to `"50"`, meaning 50 cents, and the paused session reports a `list_cost` of `"53"`. List cost is the running total of the session's consumption at public list rates.

*Diagnosis:* This is expected and is not a billing error. Several things can contribute.

**The last request ran to completion.** Enforcement happens between model requests. The request that pushed the total over was admitted while the session was still under the cap, so it was allowed to finish. Each thread can do this once: model spend beyond the cap is at most the cost of one model request per thread.

**That response's tool calls still ran.** Any web searches they made, and the running time they took, were added to list cost as well.

**Async work was still open.** In a session that uses async tools, the platform checks the cap before each tool call too, and new calls don't run after the cap is reached. Work already open keeps adding to list cost until it ends, and that includes a call you allow while the session is at its cap.

**The displayed number is rounded.** `list_cost` on the session and its events is given to the nearest whole cent, whereas enforcement uses the exact amount. Rounding accounts for up to half a cent in either direction.

*Fix:* Size the cap with this margin in mind. The budget bounds new work; it is not an exact stopping point.